Beatriz administers a multi-tenant gateway that sits between many users and several Model Context Protocol (MCP) servers. To cut traffic, she wants to keep copies of responses, but she needs a rule for when a copy fetched for one person can go to another.

The `cacheScope` field in MCP proposal SEP-2549 (created 2026-04-09, Final) provides that rule:

- `"public"`: any client or intermediary, such as a shared gateway or proxy, MAY cache the response and serve it to any user.
- `"private"`: only the requesting user's client MAY cache the response. Shared caches such as multi-tenant gateways MUST NOT serve a cached copy to a different user.

Her gateway can therefore store and share results marked `"public"`, which is also the default when the field is absent, and leave caching of `"private"` results to the user's own client. The current MCP specification is authoritative over the proposal.